**Our base URL comes from `ANTHROPIC_BASE_URL`, but I'd like to set the API key in Java code. Can one Claude client do both?**

It can. In the Anthropic Java SDK, `fromEnv()` is available on the client builder as well as on `AnthropicOkHttpClient` directly. Calling it on the builder loads settings from system properties or environment variables, and you can then set options explicitly before `build()`:

```java
AnthropicClient client = AnthropicOkHttpClient.builder()
    .fromEnv()
    .apiKey("my-anthropic-api-key")
    .build();
```

In this setup, `.fromEnv()` picks up values such as `ANTHROPIC_BASE_URL` or the `anthropic.baseUrl` system property, while `.apiKey(...)` provides the key from your code. Note the difference between the two forms: `AnthropicOkHttpClient.fromEnv()` hands back a finished client, whereas `builder().fromEnv()` lets you keep chaining.